`deep-researcher` is an example of a quickstart name that the Claude Managed Agents onboarding command accepts.

```
/claude-api managed-agents-onboard deep-researcher
```

With a quickstart name after the subcommand, onboarding proceeds from that template. The command has two other forms: with no argument it runs an interview that starts from the user's description of the task, and with a URL the page at that address replaces the interview.